**Q: My plan was for each service to fetch the signing secret at startup with `GET /v1/webhooks/{id}` on Claude Platform on AWS. The role has `GetWebhook`. Will that work?**

That plan won't work. The AWS IAM action `aws-external-anthropic:GetWebhook` does authorize `GET /v1/webhooks/{id}`, so the call itself is permitted, but the response holds the webhook's metadata only. Webhook signing secrets on Claude Platform on AWS are write-only, and `GetWebhook` does not return them. Your services will see details about the webhook without the secret they were looking for. Regenerating the secret is a different operation, `POST /v1/webhooks/{id}/regenerate_signing_secret`, and it needs its own action, `RotateWebhookSecret`.